**Two entries for the same person at the same time**

Sometimes a timesheet shows one worker with entries whose times overlap. The prescribed handling is to raise a flag, and combining the entries automatically is ruled out. This is one of several normalizing rules meant to keep the hours honest before payroll is prepared. It is an instruction to Claude in payroll-prep, a skill that ships in the Small Business plugin from Anthropic.